A separate organization is the way to try customer-managed encryption keys (CMEK) on Claude Enterprise before committing to them. There are two reasons. Adding an AWS KMS key is irreversible: it can't be removed from the organization or replaced. And because CMEK applies organization-wide on Claude Enterprise, adding the key turns off or changes some features for every user, not just for the people running the test.